**Flagging confident cell type predictions after label transfer**

A default cutoff of 0.5 decides which transferred cell type labels count as confident. Each cell's confidence is the largest of its prediction probabilities, and cells that meet or exceed `confidence_threshold` are marked true in a `confident` column:

```python
adata_query.obs["predicted_cell_type"] = query_model.predict()
soft = query_model.predict(soft=True)
adata_query.obs["prediction_confidence"] = soft.max(axis=1)
adata_query.obs["confident"] = adata_query.obs["prediction_confidence"] >= confidence_threshold
```

An scVI reference gets none of these columns, since they are written only when `model_type` is "scanvi". The code is part of the scArches (single-cell architecture surgery) pipeline in the scvi-tools skill of Anthropic's bio-research plugin, `map_query_to_reference`.